**Q: Zoom Video Management: scope to upload a file, and scope to list every video?**

For uploads, "Upload file for video management" is listed with `video_mgmt:write:file` and `video_mgmt:write:file:admin`. For the full video list, "List all videos" is listed with `video_mgmt:read:list_videos` and `video_mgmt:read:list_videos:admin`.

Both mappings come from the granular OAuth scopes reference in the oauth skill of the partner-built Zoom plugin in `anthropics/knowledge-work-plugins`. The upload endpoint is the only entry in its files group. "List all videos" sits in the Videos group and has a different scope from the narrower list endpoints, which use `video_mgmt:read:list_channel_videos` and `video_mgmt:read:list_playlist_videos`.